`/tui` is the Claude Code command for switching renderers: `/tui fullscreen` moves to fullscreen rendering and `/tui default` switches back. Each switch restarts the Claude Code process. Because of that dependency, the command only takes effect in a session that Claude Code is willing to restart. When it declines the restart, the renderer stays the same and nothing is saved. The message it prints, which begins with `Cannot switch renderers`, identifies the cause.